An EFS-off workspace is the place for ineligible customers' Claude requests when a platform offers Enterprise Frontier Safeguards (EFS) to customers (beta). EFS sends safety data to a bucket that the platform or customer holds, and it applies to every request in a workspace that has it on. Customers who aren't eligible don't get EFS through the platform, so their requests go through a separate workspace. A platform with both eligible and ineligible customers therefore runs one with EFS off alongside its EFS workspaces.